**Q: How can my in-chat MCP widget offer an "expand" button that takes over the whole screen?**

Use `app.requestDisplayMode({ mode })` from `@modelcontextprotocol/ext-apps`. It asks the host to switch the widget between `"inline"`, `"pip"` and `"fullscreen"`. Before showing the button, check `getHostContext().availableDisplayModes`, and hide the control if the mode you want isn't offered. The `build-mcp-app` skill in Anthropic's `mcp-server-dev` plugin gives this pattern:

```js
if (app.getHostContext()?.availableDisplayModes?.includes("fullscreen")) {
  expandBtn.hidden = false;
  expandBtn.onclick = () => app.requestDisplayMode({ mode: "fullscreen" });
}
```

The host answers the request by firing `onhostcontextchanged` with a new `displayMode` and new `containerDimensions`. Your widget should then re-render at the new size.